A US-trained associate is asked to assess one brand for launch in New York, Berlin and London, and hopes to reuse a single analysis for all three. The `/ip-legal:clearance` trademark skill in Anthropic's claude-for-legal repository warns against that: the framework for likelihood of confusion is jurisdiction-specific, and Claude is told not to apply the wrong one. US federal circuits use multi-factor tests (*du Pont*, *Polaroid*, *Sleekcraft*) that look at things like strength of the mark, similarity, proximity of goods, channels, buyer sophistication, actual confusion and intent. The EU uses global appreciation under Art. 8(1)(b) EUTMR, a holistic assessment through the eyes of the average consumer. The UK, under TMA 1994 §5(2), follows the EU global appreciation approach post-Brexit but with diverging case law, so the skill calls for checking UK-specific decisions.